The setup checklist for verifying the Access Transparency transparency log (beta, read through the Compliance API) has three items. The first is a Compliance Access Key carrying the `read:compliance_activities` scope. The second is your organization's UUID, which you copy from the Claude Console and never from the API you are verifying. The third is durable storage for the last checkpoint you verified, where a checkpoint is the signed statement that commits to every entry in the log so far. The log itself is Anthropic's append-only, signed record of your organization's Access Transparency events.